**What strings come back in a Claude SDK error's `.type`?**

*I noticed Claude SDK exceptions have a `.type` field. Before I write comparisons against it, what do the values look like? Class names such as `RateLimitError`?*

They are the Claude API's error type strings, written in lowercase with underscores, and they differ from SDK class names. The `.type` property on `APIStatusError` subclasses returns values including these four:

- `"invalid_request_error"` goes with HTTP 400, an invalid request format or parameters.
- `"authentication_error"` goes with HTTP 401, an invalid or missing API key.
- `"rate_limit_error"` goes with HTTP 429.
- `"overloaded_error"` goes with HTTP 529, when the API is temporarily overloaded.

Other values exist too, such as `"billing_error"` and `"permission_error"`, so treat these four as examples when you write your branches.